**I'm not an engineer. Is there any point in me running an "eval" on Claude, or is that overkill?**

There is a point, and it doesn't take complex infrastructure. An eval, short for evaluation, is a systematic test of how well Claude performs on a type of task. The lightweight version in Claude Academy's Claude 101 course compares Claude's output with work you've already done yourself, such as a dataset you analyzed by hand. You get two things from it. It develops your intuition for working with Claude on the tasks that matter to you, and it shows where to focus your effort when reviewing Claude's output and refining your prompts.